# Worked example: asking Claude for a long technical manual from TypeScript

A developer wants one Messages call to `claude-opus-5-6` to draft a lengthy product manual, so the first attempt with the Anthropic TypeScript SDK (`@anthropic-ai/sdk`) sets `max_tokens: 30000` on `client.messages.create()` without streaming.

That call never reaches the network. The SDK treats `max_tokens` as a predictor of how long a non-streaming request could run. Any value above 21,333 works out to more than 10 minutes, and the SDK throws an `AnthropicError` in place of sending the request.

The check guards against a real risk. Some networks might close a connection that has been idle for a while, and a non-streaming request with a large `max_tokens` can then fail or time out with no response from Anthropic. Longer-running requests belong on the streaming Messages API.

The developer still wants one finished message, so the recommended streaming helper fits:

```typescript
import Anthropic from "@anthropic-ai/sdk";

const client = new Anthropic();

const stream = client.messages.stream({
  max_tokens: 30000,
  messages: [{ role: "user", content: "Draft the product manual." }],
  model: "claude-opus-5-6"
});
const message = await stream.finalMessage();
```

`finalMessage()` resolves to the complete message. An application that prefers to handle each event itself would pass `stream: true` instead.

Switching to the helper changes how headers are read. `client.messages.stream()` does not return an `APIPromise`, the promise type that most SDK methods return, so `.asResponse()` cannot be called on it. Calling `.withResponse()` on the stream gives access to the response headers. The helper `client.beta.messages.toolRunner()` returns no `APIPromise` either, and its headers are read through SDK middleware.